**Listing groups with Claude Code managed settings from a shell**

To see from a terminal which RBAC Groups in a Claude Enterprise organization have Claude Code managed settings, send a GET request with three headers: the API version, the required beta value, and a bearer token containing an organization-level Admin API key scoped `read:claude_code_managed_settings`.

```bash
curl https://api.anthropic.com/v1/organizations/claude_code/managed_settings/rbac_groups \
  -H "Authorization: Bearer $ANTHROPIC_API_KEY" \
  -H 'anthropic-beta: ce-claude-code-managed-settings-2026-10-06' \
  -H 'anthropic-version: 2026-10-21'
```

Dropping the `anthropic-beta` line gives a `404`. The operation invoked is List RBAC Group Claude Code Managed Settings, from the beta Claude Code Managed Settings API.